The Brevo plugin for Claude provides three email campaign tools and one tool for A/B test results. Its Claude marketplace listing says users can analyze email campaign performance and have Claude draft campaigns, while Claude will never send or schedule email campaigns. The four tool names are:

```
email_campaign_management_get_email_campaigns
email_campaign_management_get_email_campaign
email_campaign_management_create_email_campaign
campaign_analytics_get_ab_test_campaign_result
```